Tomás maintains an onboarding script that sets up a separate area for each new product team in his company's Anthropic organization. When a call fails, the script logs only the status number, so every failure reads "400" and nobody can tell them apart.

His script calls Create Workspace, a beta endpoint of the Claude API (`POST /v1/organizations/workspaces`). The endpoint puts its specific error code in the response body, at `error.details.error_code`. Most of those codes share HTTP 400, among them `approval_required`, `storage_verification_failed` and `user_profile_not_found`, so the status alone cannot identify the cause. Tomás should parse the body and log `error.details.error_code` next to the status.

His handler also needs a fallback branch. Like any other method of the Claude API, Create Workspace can return the general HTTP errors as well as its own codes.